`usage`, the object of token counts that an application logs from its Claude API calls, is priced in four parts: regular input, output, cache writes and cache reads. Each part has a separate rate. Prompt cache writes cost 1.25x the input rate for the 5-minute duration and 2x for the 1-hour duration. Cache reads cost a fraction of base input, and that fraction differs by model. Take the actual values from Anthropic's pricing page at the time the rates are fetched. A remembered rate or multiplier is not acceptable.